The brand-review skill in Anthropic's marketing plugin checks marketing content against brand voice, style guidelines and messaging standards. Its inclusive language guidance says to avoid ableist language, and it gives three examples of such terms: "crazy", "blind spot" and "lame". The plugin that contains this skill is published in the knowledge-work-plugins repository on GitHub.